Getting an IAM role approved is holding up a Ruby developer who is adding lesson summaries to a language-tutoring app. The company already issues tokens for Amazon Bedrock, and the developer wonders whether one would be enough. It is: Bedrock accepts bearer tokens instead of AWS credentials, which helps teams that need access without managing IAM roles or account-level permissions. With the Anthropic Ruby SDK, the token goes into the `api_key` argument of `Anthropic::BedrockClient.new`, and the region goes into `aws_region`. The call itself takes `model:`, `max_tokens:` and `messages:`, shown here for Claude Opus 4.6 on `bedrock-runtime`:

```ruby
require "anthropic"

client = Anthropic::BedrockClient.new(
  api_key: "your-bearer-token",
  aws_region: "us-west-2"
)

message = client.messages.create(
  model: "us.anthropic.claude-opus-4-6-v1",
  max_tokens: 1024,
  messages: [{role: "user", content: "Summarize a lesson on French greetings."}]
)
puts message.content.first.text
```